The `/workflows` progress view in Claude Code displays each phase of a dynamic workflow, a script that orchestrates many subagents, along with the phase's agent counts. These keys move through it:

| Key | Action |
| :- | :- |
| `↑` / `↓` | Select a phase or agent |
| `Enter` or `→` | Open the selected phase, then an agent's detail |
| `Esc` or `←` | Go back one level |
| `j` / `k` | Scroll an agent detail that overflows |
| `f` | Filter the selected phase's agents by status; repeat to cycle |

A footer in the view lists the key for each action.